**Q: Ported working code from the Claude API to Microsoft Foundry. Every call with `speed` set to `"fast"` now errors. What did I break?**

Check which model your deployment uses. On Microsoft Foundry, the deployment determines the speed, and it returns an error for any `speed` value it does not support. That holds even when the underlying model supports that speed.

Claude Opus 5.5 shows the pattern. The model has fast mode, the premium option for higher output tokens per second, but a `claude-opus-5-5` deployment rejects `"fast"`. The fix has two parts: point the requests at a `claude-opus-5-5-fast` deployment, and remove `speed` from them. Claude Fable 5.2 and Claude Mythos 5.2 have their own fast mode IDs on Foundry too, `claude-fable-5-2-fast` and `claude-mythos-5-2-fast`.